**How traffic exits an Anthropic-hosted Claude Tag sandbox**

When Claude, working on a Slack channel request in an Anthropic-hosted environment, makes an outbound request from its sandbox, the exit depends on the kind of call. A git operation or a call to the GitHub API passes through a dedicated GitHub proxy. Other outbound requests from the sandbox, such as calls to a monitoring service or another HTTP API, cross the layer that Claude Tag places between the sandbox and external hosts. That layer is called Agent Proxy.